**Is Omni Analytics' governed data foundation only for AI agents, with human analysts working somewhere else?**

No. The Omni Analytics listing in the Claude Marketplace says that humans and agents both use it. Each can query, and build on top of, what Omni calls "a governed and collaborative foundation of logic and context about your data." Omni presents this shared base as the reason it delivers reliable, consistent data answers. An analyst asking a question and an agent running a query draw on the same logic and the same context about the organization's data. Omni's platform as a whole is built on a governed semantic layer and is powered by Claude.